Two things change between a Claude Console (Claude Platform) organization and a Claude Enterprise (claude.ai) organization when you automate administration: the key that authenticates the request, and the list of endpoints that the organization may call. The address does not change. Both organization types send their requests to the Claude Admin API, one collection of endpoints rooted at `https://api.anthropic.com/v1/organizations/`, and they authenticate with different Admin API keys.